Some design problems would never have appeared in a multi-week doc review and would have arrived too late as user feedback, says product manager Jess Yan. Her team found them by building with its own primitives, and what it learned led to several rounds of changes to the API abstractions and Claude Console UX for Claude Managed Agents. Yan notes in "Product development in the agentic era" that arguing over API shapes and checking the bare-metal experience with raw curl requests remain part of the team's practice.